Social media, internal comms and Slack call for casual language, contractions and visible personality, which Tribe AI's Brand Voice plugin rates Low. Most emails, presentations and blog posts get Medium, a clear and professional but conversational style. Proposals, RFPs and enterprise comms get High, with complete sentences, industry terminology and structured format. These three levels make up the formality dimension of tone in the plugin's brand-voice-enforcement skill.